An event planner gives Claude a vague brief for a conference schedule and dreads a long back-and-forth in paragraphs. He would like to pick from options and see the timeline drawn out, without opening a separate diagram program.

Chat in Claude Desktop on third-party (3P) supports both. Claude can present multiple-choice clarifying questions with the `AskUserQuestion` tool, so he can choose an answer rather than compose one. Claude can also draw charts, diagrams and question forms right in the conversation.

Drawings have narrow network reach. A drawing's frame can reach at most a few public library sites, and each one only if the `allowedEgressHosts` allowlist allows that site. If a drawing needs one of those library sites, his administrator has to allow it there. A click in a drawing can open a web link.